**Network errors in Claude API span delivery**

Some OpenTelemetry deliveries from the Claude API fail without a usable HTTP response. These deliveries go to a *destination*, the configured OTLP endpoint of your observability platform. The Claude Console names five such errors, and each points to a different part of reaching the endpoint.

Two concern the hostname. "Invalid address" appears when the endpoint's hostname doesn't exist, or when it doesn't resolve to a public IP address. "Temporary DNS failure" is about the lookup itself failing, for example because the hostname's DNS server returned an error. The first calls for checking the name and what it resolves to, while the second calls for checking DNS service.

The other three concern the exchange with the endpoint. "Connection failure" reports that the API couldn't connect. "TLS failure" indicates a TLS problem, and the endpoint's certificate is one example. "Timeout" says the endpoint didn't respond in time. For each request, the endpoint has 5 seconds to complete the TLS handshake and 5 seconds to send response headers, and a whole delivery times out after 10 seconds, including any resend.

One related error does come with a response but is also about where the endpoint lives. "Redirect (status 3xx)" means the endpoint redirected the request. Because the Claude API does not follow redirects for span delivery, the destination has to hold the address that the redirect names.